**Worked example: a lost laptop on a Claude Team plan**

Priya is an Owner of a Claude Team organization. Marco, a developer on her team, reports that he left his laptop on a train while signed in to Claude. Priya wants his sessions ended now, and she wants Marco to stay on the team.

She uses "Sign out everywhere," a beta feature for Team and Enterprise organizations that is intended for a lost device or a possibly compromised account. She goes to Organization settings > Members, clicks the three-dot "..." menu to the right of Marco's name, and selects "Sign out everywhere."

Marco's sessions end on every device, and his trusted devices are revoked. His Claude Code and Claude Desktop sessions that were authorized for the organization will have to sign in again the next time they're used. His membership is untouched: he remains in the organization with the same role, and none of his chats or projects are deleted. He can sign in again right afterward from another machine.

Priya notes two things that the action leaves alone. Marco's scheduled Claude Code routines continue to run, and any computer connected to Cowork remains linked.

Different people would change the outcome. Had Marco been an Owner, only another Owner could have signed him out. Priya can't apply the action to herself, and nobody can apply it to the Primary Owner. If her goal had been to keep Marco out entirely, she would also have needed to remove him from the organization or from the identity provider.